Priya administers Slack and Claude for a logistics company on the Enterprise plan. During a pilot, her team ran a throwaway test thread with Claude, and she wants Anthropic's stored record of that one thread gone while the rest of the channel's history stays. She looked for a button in Slack and in the Claude admin settings and found nothing that small.

No control in either place deletes a single thread's transcript. The tool that fits is the Compliance API. Claude Tag, which is Claude working inside Slack, stores a thread's work as a session with a transcript. On the Enterprise plan with the Compliance API enabled, an organization can delete a Claude Tag session, together with its transcript, by the session's ID. The endpoint that deletes sessions is in beta, and a completed deletion can't be undone.